**I like strict parsers, so my JWT validator throws on any field outside my schema. Good practice for the grants that Claude Managed Agents sends, right?**

Loosen that behavior here. An authorization server should ignore claims it doesn't recognize in a workload authorization grant, the short-lived JWT that Anthropic sends to identify a Claude Managed Agents agent and its organization (beta, available by request). An unfamiliar claim isn't grounds for rejection. Stay strict on the actual checks, such as an exact `iss` match against a stored customer issuer, the signature, `aud`, the `nbf` to `exp` window and `jti` replay, and skip over the fields you don't know.